**The limit on how broad an added IP range can be**

The Claude API's beta IP Allowlist has a shortest prefix that it accepts for a range's IP version. If a request adds a range to an organization's allowlist that is broader than the API accepts, the response has HTTP status 400. Its details report that shortest prefix as the number `min_prefix_length` and the offending range, normalized, as the string `ip_range`. The error's code is:

```
error_code: "ip_allowlist_range_too_broad"
```